**Q: If a wholesale customer has paid a deposit but the order hasn't gone out, am I right that the month-end-prep example in Anthropic's Small Business plugin doesn't count it as revenue yet?**

Correct. The sample profit-and-loss (P&L) narrative in that skill tells the owner of a candle business about USD 2,800 in deposits from the Petal & Bloom wholesale order, which hasn't shipped, and says "those aren't revenue until delivery." The item appears in the narrative's watch list for April. The example calls this a common blind spot for small businesses and counts flagging it among the things that make the narrative work. The plugin states that it does not provide financial, tax, legal, or HR advice, and that outputs should be reviewed by you and, where appropriate, a qualified professional before use.